**Before leaving thinking drops enabled**

Letting the Claude API discard invalidated `thinking` blocks is reasonable when measuring, when a fix is in progress and the stopgap is recorded, or when the loss is intentional, as after a summary your code wrote. Hiding an edit that recurs in your code is not among those cases. Evaluate on your own workload first, and track how many responses in each session show a `prefix_binding_mismatch` entry in `input_transformations` until the edit is repaired. The setting under these limits is `prefix_mismatch_behavior: "drop_block"`, from the `thinking-binding-controls-2026-08-01` beta.